**Q: Where's the endpoint list for Claude Enterprise engagement and adoption data? I have the key but no URLs to read up on.**

A: The Claude Enterprise Analytics API has its endpoint reference in the API docs under `api/beta/organization/analytics`:

https://platform.claude.com/docs/en/api/beta/organization/analytics

That reference documents the endpoints that return engagement, adoption, and cost data for Claude Enterprise organizations. Before you send requests, confirm that your key is an Analytics API key, meaning an Enterprise Admin API key created in claude.ai with the `read:analytics` scope. A Console Admin API key (`sk-ant-admin01-...`) cannot call this API. Send the `anthropic-version` header on every request, and plan around the default rate limit of 60 requests per minute, which applies to the whole organization across all endpoints in this API rather than to each key.